After a Terraform apply, the instructions stored for Claude in a travel-insurance startup's claims channel on Slack were gone. The developer had written only this, expecting it to change one value and leave the rest alone:

```hcl
resource "anthropic_beta_claude_tag_slack_channel" "claims" {
  slack = {
    workspace_id = "T01ABCD2EFG"
    channel_id   = "C0123456789"
  }

  settings = {
    enabled = true
  }
}
```

A Claude Tag resource in Anthropic's Terraform provider describes the complete settings of one Slack channel or workspace. Terraform clears whatever the block omits, and an inherited value takes over, such as the workspace's value in a channel. The one exception is a channel's reply mode, which is not cleared when left out.

Stored settings cleared by that first apply can't be restored. The developer must write `instructions` into `settings` again, along with every other value the channel should hold. The underlying Claude Tag API is in beta, for Claude Enterprise organizations only.